**Q: I want an alias that opens Claude Code in VS Code and fires off "review my changes" automatically. Doable?**

The link gets you partway. The URL `vscode://anthropic.claude-code/open`, which opens a Claude Code tab in VS Code, takes an optional `prompt` query parameter. Its text is pre-filled in the prompt box but not submitted automatically, so you still send it yourself.

The value must be URL-encoded, which is why the spaces below appear as `%20`. This URL opens a tab with "review my changes" waiting in the prompt box:

```text
vscode://anthropic.claude-code/open?prompt=review%20my%20changes
```